An automated journey in Attentive can start from a template or from a supported trigger, and a marketer can construct it through an AI assistant such as Claude. Adding and editing steps and branches, then publishing, pausing or archiving the journey, are handled by the journey features of the Attentive MCP server. The plugin is listed in the Claude marketplace under the name Attentive.